Chat history in a garden-planning app lives in a table with a single text column per reply. The developer notices that Claude's responses hold other items besides the answer, some of them empty, and her save routine discards them.

Those items come from thinking, the reasoning Claude can do before answering. A Messages API response on Claude Platform can include thinking blocks and redacted thinking blocks. They involve summaries and signatures, they can be streamed, and they can go back to Claude in later requests. By default the text of the thinking is left out; setting `display` to `"summarized"` fills each thinking block with a readable summary.

She should store the whole response content and resend it unchanged, empty blocks included. In the Python SDK, with `first` as the earlier response and `messages` as the conversation:

```python
messages.append({"role": "assistant", "content": first.content})
messages.append({"role": "user", "content": "What if the bed gets only morning sun?"})
```